# Worked example: the scopes behind a shared line group's life cycle

Suppose an integration sets up a Zoom Phone shared line group (SLG), runs it and later removes it. The granular scopes reference in the Zoom plugin (repository anthropics/knowledge-work-plugins) gives the OAuth scope for each endpoint involved. The example uses `:admin`; every scope also exists with `:master`.

**Setup.** The app creates the group, adds members, assigns phone numbers and adds a policy setting. All four are write actions on different resources:

```
phone:write:shared_line_group:admin
phone:write:shared_line_member:admin
phone:write:shared_line_group_number:admin
phone:write:shared_line_group_policy:admin
```

**Operation.** Listing groups takes `phone:read:list_shared_line_groups:admin`, and getting one takes `phone:read:shared_line_group:admin`. Editing the group takes `phone:update:shared_line_group:admin`. The group's policy is read with `phone:read:shared_line_group_policy:admin`. Two endpoints, "Update a shared line group policy" and "Update an SLG policy setting", share `phone:update:shared_line_group_policy:admin`.

**Removal.** Taking out one member or several members uses a single scope, and the same holds for unassigning one phone number or all of them. Deleting an SLG policy setting and deleting the group each have their own scope:

```
phone:delete:shared_line_member:admin
phone:delete:shared_line_group_number:admin
phone:delete:shared_line_group_policy:admin
phone:delete:shared_line_group:admin
```

**Tally.** The example needs four write scopes, three read scopes, two update scopes and four delete scopes, thirteen in total. These cover the sixteen endpoints in the Shared Line Group table, because three pairs of endpoints each share a scope.